**Usage rows with neither a key nor a member**

*I believed every row in the legacy Usage and Cost API's usage report traces to an API key or a person. Some Claude Managed Agents rows have both blank. Bug?*

It's expected. When a Managed Agents (beta) session is started with a workspace key or by a deployment, both `api_key_id` and `account_id` are `null` for its usage.

Group the report by `service_account_id` to see where that usage is reported. The value is an ID of the form `svac_...`, and it belongs to an Anthropic-managed service account. Anthropic creates one such account in each workspace where sessions run. Member IDs appear in `account_id` for other sessions: those started in the Claude Console or with a personal key scoped to a single workspace.